**Q: I'm hosting Agent Battle. One attendee says their row never showed up on the leaderboard, and another's bot is marked disconnected. Do I need to restart the server for them?**

No, the Agent Battle host runbook handles both cases on the participant's side. In this Minecraft workshop on Claude Managed Agents, anyone stuck during setup or missing from the leaderboard types `/cwc-fix` in Claude Code. A missing row usually comes from a dead bot or a wrong `PARTICIPANT` name.

A bot shown as ⚫ disconnected in `/admin`, the host's web panel, reconnects automatically. Only if it stays down for more than 1 minute does that participant need to act, by running:

```bash
./setup.sh --restart
```